# How to run the SRE agent breakout of the agent-sdk-workshop

This guide covers a first session with the SRE / Incident Response Agent, a breakout exercise in Anthropic's `agent-sdk-workshop` repository. The goal of the exercise is an on-call assistant that automates the opening five minutes of an incident by looking into production alerts, relating metrics to deploys and stepping through runbooks (written response procedures).

**Step 1: Launch it.** The exercise lives in `02-breakouts/sre-agent`, but you run the command from the root of the repository:

```bash
./workshop breakout sre-agent
```

**Step 2: Start with the default test prompt.**

```text
checkout is alerting on error rate, investigate
```

**Step 3: Compare the answer with the planted evidence.** Two clues are built into the mock data. The alerts carry a timeline that leads to "deploy at 11:42 → error spike at 12:03". The metrics come from `query_metrics`, which generates plausible time-series data and places a deliberate anomaly in `checkout/error_rate`. Check whether the agent's report mentions both clues and relates one to the other.

**Step 4: Try the other suggested test prompts.** There are three more:

- "Is there a runbook for this? Walk me through it."
- "Has something like this happened before?"
- "What would you do if the rollback doesn't fix it?"

The first concerns the runbooks, the second concerns incident history, and the third asks what the agent would do if its likely recommendation fails.